# `Issuer mismatch in authorization server metadata`

`Issuer mismatch in authorization server metadata` is the error that stops OAuth discovery in the MCP Inspector. During discovery, the Inspector fetches metadata describing the authorization server that protects a remote MCP (Model Context Protocol) server. RFC 8414 §3.3 requires the `issuer` in that metadata to equal the URL it was fetched for, and the Inspector fails with this message when the two differ. A mismatch is sometimes deliberate. Microsoft Entra ID's multi-tenant `organizations` and `common` endpoints, for example, name a `{tenantid}` template as their issuer.